**I added `environment: mcp-registry-publish` to my publish job. Is my registry token protected now?**

Not by that line alone. In a GitHub Actions workflow that publishes to the MCP Registry (currently in preview), declaring `environment:` is what lets a job read an environment secret, but it adds no protection itself. If the environment doesn't exist yet, GitHub creates it automatically on the first run with no protection rules. The job also still receives ordinary repository and organization secrets. Protection comes from two things: saving the token as a secret on that environment, and configuring the environment's rules. Restrict it to your default branch and/or release tags with a deployment branch rule, and for the strongest setup add a required reviewer.